**Q: I'm building a Claude Code plugin and want help writing its slash commands. Does Anthropic publish anything for that?**

Yes. The plugin-dev toolkit in the anthropics/claude-plugins-official GitHub repository has seven skills, and one of them, command-development, is devoted to creating Claude Code slash commands. It explains the command file format, the YAML frontmatter fields that configure a command, and dynamic arguments such as `$ARGUMENTS`, `$1` and `$2`. File references, bash execution, and command organization and namespacing are also covered, along with best practices. For plugin authors, the skill describes plugin-specific features such as the `${CLAUDE_PLUGIN_ROOT}` environment variable, integration with a plugin's agents, skills and hooks, and patterns for validation and error handling.